**Q: We're about to add Claude Tag to our workspace. Should we just drop Claude into one big general channel for everything?**

You'll get better results from channels that each hold one kind of work. With Claude Tag, the knowledge Claude has in a channel is drawn from that channel itself: the message history, whatever instructions and memory have been saved there, and the tools connected to it. If a channel sticks to a single job and has tools suited to that job, Claude learns the job well. That focus is what turns Claude into a specialist for the channel. So keep each type of work in its own channel, and connect the tools that match it there.